A product designer at a furniture retailer is sketching buttons for the help area of the store's site: one to start a conversation with Zoom's assistant, one to tuck it out of sight, one to finish the conversation. Before handing off the mockup, he asks the developer which actions the page can actually trigger.

The virtual-agent skill in the Zoom plugin, a partner-built Claude plugin in the anthropics/knowledge-work-plugins repository, lists five control calls in the Zoom Virtual Agent web lifecycle:

```text
open
close
show
hide
endChat
```

These calls form step four of that lifecycle. They are executed after the page has injected the script with an API key and env, waited for `zoomCampaignSdk:ready` or `waitForReady()`, and registered its event listeners. The developer can map the designer's buttons to these calls and wire them up only once the listeners are in place.